Ever since Kenji linked his Claude Ultra plan to his Claude Console organization, the credits he bought earlier have stopped shrinking. His résumé-feedback site still sends requests to the Claude API all day, so he wonders whether usage is being counted.

It is, against a different pot. In an organization linked to a Claude Max, Ultra, or Team plan, the plan's included API credits are spent first. Purchased credits are used after those. His site is drawing down Ultra's $200 USD monthly credit, and the purchased balance waits behind it.

Auto-reload, which adds credits to the purchased balance, follows its own rule. It looks only at the purchased balance and reloads when that balance reaches the threshold he set. Included credits play no part in that check, so a reload can happen while included credits remain.